An agent that pushes branches could try to add or edit a GitHub workflow file, and leaving a token's Workflows permission at no access makes GitHub reject such a push. Existing CI is a separate matter: if it runs on every pushed branch, it runs the agent's branch before anyone has reviewed it, which is why push-triggered workflows should not be able to reach secrets. The Sentry autofix quickstart in anthropics/claude-quickstarts applies this to its `GITHUB_TOKEN` in `.env`, a fine-grained, single-repository token with read and write on Contents and on Pull requests.